An HR coordinator already uses Claude Cowork to format onboarding checklists, a use his IT team has signed off on. Now he is considering dropping in a folder of highly sensitive personal data about employees, to save an afternoon of sorting. Nobody has told him no, but nobody has said yes either. Cowork, the Claude tool that works autonomously with access to files, apps and connectors, should not be used for highly sensitive personal data outside the boundary that the organization's IT team has explicitly approved. The approval has to be explicit, so silence doesn't count. He keeps those records out of the folder Claude is pointed at and checks with IT on whether this data falls inside the approved boundary.